Before merging a change, the maintainer of a board-game rules referee wants proof. A contributor marked the long rulebook prompt for reuse across requests, and the pull request says only that it "should work".

The proof is in the response. With prompt caching in the Claude Go SDK, hits are verified from the usage object that comes back with a message, through two fields: `resp.Usage.CacheCreationInputTokens` and `resp.Usage.CacheReadInputTokens`.

```go
resp, err := client.Messages.New(context.Background(), params)
if err != nil {
    log.Fatal(err)
}
fmt.Println("created:", resp.Usage.CacheCreationInputTokens)
fmt.Println("read:", resp.Usage.CacheReadInputTokens)
```

Here `params` carries a `CacheControl` marker on the last `System` block. The maintainer sends two rules questions and compares the printed numbers. A marker built with `anthropic.NewCacheControlEphemeralParam()` has the default 5-minute TTL (time to live), so the second question should follow within that window.